The host openapi.enginy.ai is the address reached by a connector that ships with a B2B prospecting plugin for Claude. According to the Claude marketplace listing, that connector carries the same name as the plugin it belongs to, Enginy. The plugin's stated purpose is finding prospects by hiring signals, enriching contacts and previewing personalized campaigns.